**Q: We haven't connected the Learning Commons Knowledge Graph. Will `k12-lesson-plan-creation` fail without it?**

It won't. Anthropic's `k12-lesson-plan-creation` skill works with or without the Learning Commons Knowledge Graph, whose Claude connector gives access to academic standards across all 50 states. The skill describes itself as fully functional without the connector.

In Step 0 (Route), which happens silently before anything else, the skill tells Claude to check whether Knowledge Graph tools such as `find_standard_statement` are available in the conversation. The result decides which path Step 2 takes for grounding the lesson in standards. When the tools are connected, Claude is told to call them before drafting. Otherwise it drafts from best knowledge and adds a footer saying that the plan was generated without the Knowledge Graph.